**Resumed subagents in Claude Code 2.1.327**

Subagents in Claude Code had two resume behaviors changed in version 2.1.327 (November 17, 2026). A subagent resumed by a message from a sibling subagent began following the session's permission settings, so it may ask for permission, or be refused where nobody can answer. A subagent launched without a model began staying on the model it started on when resumed, including after the user ran `/model`.